Every Friday, a security analyst at a bicycle-rental company opens an admin page, downloads a file of organization events, and pastes rows about Claude usage into the team's log system. A developer is asked to replace that chore with a scheduled job.

The Compliance API is the right foundation for that job. It gives Claude Enterprise and Claude Console customers programmatic access to their organization's Activity Feed, which returns per-event records. Security, legal, and compliance teams use the API to audit activity, to retrieve or delete content, and to feed events into downstream tooling such as this log system.

The job calls `GET /v1/compliance/activities` with a key that carries the `read:compliance_activities` scope, and it sends the `anthropic-version` header on every request. The file that the analyst downloads, the claude.ai audit log export, is CSV only and has a capped lookback window.